# FAQ: is trimming tokens from a Claude API agent worth the effort?

**Will shorter requests make the answers worse?**
Rarely. Most requests that an agent sends to the Claude API contain tokens with no effect on the answer, so removing them seldom lowers output quality. The less certain part is the saving: when Anthropic measured the trimming levers, some of them did not reduce cost.

**Where do the removable tokens come from?**
They come from two places. Input trimming covers dynamic filtering in the web fetch tool, image resizing, tool search with deferred loading, and programmatic tool calling. The context lifecycle covers context editing and automatic compaction.

**Can fewer tokens ever coincide with a better score?**
Yes. With programmatic tool calling, Claude issues several tool calls from code, and only the filtered result reaches the context. Its reported result on agentic search benchmarks is 24% fewer input tokens together with a higher score.

**What do unused tools cost?**
On an earlier model, Anthropic grew an issue-triage agent's tool catalog to 502 tools. Loading every definition took the run cost from $0.55 to $1.02. Marking the extras `defer_loading` behind tool search held it flat at $0.56. Accuracy stayed in the same range, and the model never picked a wrong tool, so at that scale the penalty was financial only.

**Which lever backfired?**
Context editing did, on a short session. Anthropic tested the lifecycle levers on an earlier model without preserved thinking. On a 20-issue run they saved little or nothing, and context editing raised the cost by 73%. On the long run, compaction saved 32%, a prune in the agent's own code saved 39%, and context editing made no difference. These levers pay only when a session is long enough to need them, and the prune must not be used on models with preserved thinking.